A pie chart at a car-sharing company is meant to split Claude Code usage by subscription type, and one large slice has no label at all. The charting code received `null` and rendered an empty string.

The field involved is `subscription_type`, a dimension on every record of the Claude Code Analytics API. It holds the subscription type reported with the usage, either `enterprise` or `team`, and it is `null` when there is none. The documented example record shows that case:

```json
"customer_type": "api",
"subscription_type": null,
```

The chart needs three categories: `enterprise`, `team`, and a named one such as "None" for `null`. Because records are split by this dimension, one actor can contribute to more than one slice on the same day. The data comes from `/v1/organizations/usage_report/claude_code`, which needs Admin API credentials and covers only usage authenticated against the Claude Console organization.